**What does it mean when a Claude Code hook says an MCP tool "needs a person's approval"?**

*My hook calls an MCP tool, and now I get a message about approval. Did the hook allow the action or block it?*

The hook made no decision either way. The full message in Claude Code reads:

```
MCP tool "<tool>" on server "<server>" needs a person's approval, which a hook's call can't ask for
```

The tool requires a person to approve the call, and a call that a hook makes has no way to ask for that approval. As a result, the hook gave no verdict. Claude Code puts the fix in the message itself, so read the complete text where it appears and follow what it tells you to do.